**When I start a session in Claude Managed Agents I pass the agent ID as a string. Which version of the agent does that use, and can I lock it to a specific one?**

A bare string uses the agent's latest version, and yes, you can pin one. The `agent` parameter on session create in Managed Agents (beta) accepts three forms. The first is the string you're using, such as `agent="agent_abc123"`. The second is a pinned reference that names a version, shown here as a Python value:

```python
agent = {"type": "agent", "id": "agent_abc123", "version": 1}
```

The third is an object with `type` set to `"agent_with_overrides"`, which references the agent while replacing some of its configuration fields for that session only. For locking a version, the pinned reference is the form you want.